**Custom tools in Claude Managed Agents**

A custom tool is an entry with `type: "custom"` in the `tools` array of a Claude Managed Agents agent. The agent does not execute it; the API client does. Whenever the agent calls the tool, the call reaches the client as an `agent.custom_tool_use` event, and that event says what the client should do next. Custom tools are declared when the agent is created with `POST /v1/agents`, a beta endpoint that requires `managed-agents-2026-04-01` in the `anthropic-beta` header.